Only the JSON body reaches the worker. At a solar panel installer, the web tier answers Anthropic's calls about staff requests to Claude, then places the raw payload on a queue without its HTTP headers. The developer writing the Python worker needs a unique identifier for each delivery and expects to redesign the queue message.

The redesign is unnecessary. The service is an AI security server for Inference hooks, available only to Claude Enterprise organizations, and each delivery carries its identifier in two places: the `webhook-id` header and the `request_id` field of the body. The two values are equal, so the worker reads the one it has:

```python
import json

def delivery_id(body):
    return json.loads(body)["request_id"]  # equals the webhook-id header
```

The web tier can log `webhook-id`, and those log lines match the worker's records. A connection-failure retry reuses the same value.